`fromEnv()` exists on both Google Cloud backends of the Anthropic Java SDK, and the variables that it reads differ by class. On `VertexBackend`, for Claude Models on Google Cloud (Google managed), it reads `CLOUD_ML_REGION` and `ANTHROPIC_VERTEX_PROJECT_ID`. On the beta `GoogleCloudBackend`, for the Anthropic managed offering, it reads `ANTHROPIC_GOOGLE_CLOUD_WORKSPACE_ID` and `ANTHROPIC_GOOGLE_CLOUD_PROJECT`. Application Default Credentials are used in both cases, and `builder()` is the other way to create either backend.

```java
// reads CLOUD_ML_REGION and ANTHROPIC_VERTEX_PROJECT_ID
AnthropicClient client = AnthropicOkHttpClient.builder()
    .backend(VertexBackend.fromEnv())
    .build();
```